`implicit` is a boolean-or-null field of the Claude API's `ServiceAccountWorkspaceMember` object, which describes a service account's membership in a workspace. It is `true` for the implicit default-workspace membership that every service account has when no explicit membership exists. Such implicit memberships carry the role `workspace_user`, and they cannot be removed.